`plan` is the Claude Code permission mode best suited to exploring a codebase before changing it. Without asking you, Claude can perform reads on your computer in this mode, and it can also run commands that the auto mode classifier has reviewed and approved. That classifier is the model that checks actions in place of you in auto mode. Start a session in it with:

```
claude --permission-mode plan
```